**I turned citations on, so why are my agent's replies missing them?**

*I'm new to Claude Managed Agents. My custom tool sends back `search_result` blocks, and I've checked twice that every one has `citations.enabled` set to `true`. The `agent.message` events have no citations at all. What did I get wrong?*

Your setup matches what Managed Agents asks for, and the outcome is expected. In Managed Agents, `agent.message` events don't include citations, even when the `search_result` blocks (your retrieved content, labeled with a source and title) have citations enabled. Keep the setting, since each block must include `citations` with `enabled` set to `true`.

If your application has to display citation references, look at the Messages API. There, enabling citations on search results makes Claude attach references to the text blocks that draw on them.